A board-game rules explainer runs on Claude Platform in a workspace that has long been on Legacy Zero Data Retention (ZDR). Its maintainer is about to connect the workspace's first Amazon S3 bucket and wants to know what Anthropic keeps during the minutes before the bucket takes over.

Customer-owned storage, a feature of the Enterprise Frontier Safeguards (EFS) beta, doesn't take effect right away. Ordinarily, a workspace's Sealed Safety Data might go to Anthropic-managed storage until it does. This workspace falls under the exception: for an existing Legacy ZDR workspace on Claude Platform that gets its first bucket, Anthropic retains no more of its data during the wait than it does on Legacy ZDR.

Attaching the bucket through the Admin API moves the workspace to EFS. If the request's `message` says the workspace can't move to your own storage, create a new workspace with the bucket already attached.